A warehouse administrator at a bike rental company reads a draft data guide that says only to leave out bad records and shows a query against a made-up table. He cannot tell from it which column marks a record as bad.

The data-context-extractor skill's template, part of the data plugin in Anthropic's anthropics/knowledge-work-plugins repository, has two Customization Notes aimed at this. They tell Claude, when generating a company's data analysis skill, to add specificity and to include real examples. The reason given for the first is: "Generic advice is less useful than specific column names and values". The second says: "Sample queries should use actual table/column names".

Applied to his draft, the vague advice becomes a condition like the template's `[STATUS_COLUMN] != '[EXCLUDED_STATUS]'`, filled with the rental company's real status column and value. The sample query is rewritten against tables and columns that exist in its warehouse.